**Why Claude won't load the spreadsheet into a new table**

Lena, a researcher at a polling firm, asks `@Claude` in her project channel to create a BigQuery table and load survey results into it. Google refuses the call, although her questions about existing tables get answered.

This is how the BigQuery connector in Claude Tag behaves. Claude signs in with a service-account key, and the access tokens it gets from that key carry only Google's `cloud-platform.read-only` scope. Google therefore refuses BigQuery API calls that create or delete tables or run load jobs. The scope is not what limits queries, though: queries still run with whatever the service account's roles allow. Lena's admin controls what a query can reach through the dataset roles, granting **BigQuery Data Viewer** (`roles/bigquery.dataViewer`) on specific datasets instead of on the whole project. The table load has to happen outside this connector.